A failed upload to Claude Platform's Plugins API may come back with a header that seems to forbid trying again. Its warning is narrower than that: do not repeat the request unchecked. Finding out whether the first attempt was stored remains the right step for both upload endpoints, Create a plugin and Create a version, including the plugin check that works by resending the create. The header in question is `x-should-retry` with the value `false`.